A new staff accountant wants to know what gets written, and in what sequence, once she approves linking a crypto payment to a bill. The tres-invoice-bill-matching skill in the TRES Finance plugin for Claude Code fixes the order of its TRES mutations (GraphQL write operations) and has Claude report the result of each.

1. `matchApAr` always runs first. It is the call that actually links the sub-transaction to the invoice or bill.
2. `setManualFiatValue` runs second, and only if she opted in to aligning the payment's fiat value with the invoice or bill amount.
3. `syncSpecificTransactions` runs last, and only after Claude asks whether to sync to the connected ERP and she says yes.

If she declines both optional steps, the match is the only write made.